Leadership at a hotel group asks which departments and offices rely on Claude most, and where the risks sit. The IT director's only method so far is a staff survey that half the company ignores. Harmonic Security uses the Claude Compliance API to govern Claude use across every surface: Desktop, Web, Mobile, Claude Code, and Cowork. It classifies every interaction with proprietary detection models to surface sensitive-data exposure, prompt injection (hostile instructions hidden in input), and AI usage and adoption insights broken down by team, department, and location.

With the group's Claude Enterprise plan, the Primary Owner enables the Compliance API from Organization settings > API, a step no one else can perform. An access key is created on the same page, and the director connects the two systems with the Harmonic Security setup guide.